Wind farm technicians ask an assistant for turbine maintenance history, which it normally fetches with MCP tools. One day the lookup never happens, and the response ends with `schema_enforcement_failed`.

Two details of the setup matter. The requests to `claude-opus-5-6` on the Claude API are governed by Inference hooks, and they use strict tool use, where `strict: true` on a tool definition makes inputs follow its JSON Schema. A strict call might not match its schema or might name a client tool that the request doesn't include. In requests that Inference hooks govern, the response can then stop with `schema_enforcement_failed` instead of running server tools or MCP tools. The app should handle this stop reason explicitly: discard the response, run none of its tool calls, and avoid presenting it to the technician as a finished lookup.